**I'm new to this. What should I have lined up before applying to offer Enterprise Frontier Safeguards to our customers on Amazon Bedrock?**

Five things are required to become an Enterprise Frontier Safeguards (EFS) platform, which is a company serving Claude to its own customers through Bedrock:

- An AWS account that carries your customers' traffic.
- An AWS role with permissions that include `sts:GetWebIdentityToken` and `sts:TagGetWebIdentityToken`.
- The AWS CLI at version 2.42.0 or newer.
- An Anthropic organization, with the `ant` CLI signed in as an Organization Admin.
- Permission to apply as a platform.

That last item comes from both your Anthropic account team and your AWS account team, so you need to ask each of them before applying.